A chart on the wall of an online bookstore's engineering team tracks how well its Claude-based review summarizer scores each quarter. The line jumped in spring. Someone later remembered that the scoring rubric was rewritten that same month, and that the test machine had been rebuilt as well.

The jump cannot be read as progress. Scores from before and after a change to the grader, the function that turns an output into a score, are not comparable.

Three practices keep an eval reproducible over time. Dependencies are pinned. The case set and the grader are versioned together, so each score can be tied to the cases and scoring logic that produced it. The environment is specified. With these in place, the team knows which points on the chart share a grader and where the line has to break.